While browsing the database behind his university's Claude apps gateway, Amir finds staff names and email addresses. He is surprised, because nobody ever imported a staff list.

The gateway has no user directory. It records last-seen values from each user's own session JWT, and its `principal_emails` table keeps the last-seen email, display name and identity provider (IdP) groups for each principal, meaning each developer using the gateway. The table contains PII.

Retention is set by `admin.identity_retention_days`, which defaults to 90, and the count runs from the principal's last activity. A lecturer who uses Claude Code through the gateway every week stays in the table, while a visiting researcher who stopped in January ages out 90 days later under the default. An hourly sweep enforces the window.